**Getting warned when sessions keep waiting for a runner**

Cloud sessions can sit in the queue when a Claude Code self-hosted environment (public beta, Team and Enterprise plans) relies on its orchestrator to start runners on demand. To get a `warning` after the waiting count has been greater than 0 for a full 10 minutes, load the Prometheus rule named `ClaudeOrchestratorSessionsWaiting`. The default threshold of `> 0` doesn't suit a setup whose queue never empties. If there is always some session waiting, pick a value higher than your usual count and put it in place of the 0.